Marta administers laptops for a robotics lab. She set rules for the Claude app on every laptop, and they held for local work. When an engineer connected to the lab's shared build server, some of those rules seemed to vanish.

The engineer was using an SSH remote session in Claude Desktop. In that kind of session, Claude Code runs on the remote host, so the host's operating system, installed packages and settings affect how the organization's policy applies. Most of the policy that Claude Desktop applies to a local Code session applies on the host too. If the host has its own Claude Code managed settings, however, those take precedence over the Claude Desktop policy, as they do for local sessions. Marta should check the build server for its own managed settings first, then look at its operating system and packages.